`BetaManagedAgentsBedrockAgentToolParams` is the union type for tool configurations in the tools array of an agent in the beta Claude Managed Agents API for Amazon Bedrock. Its four members are the agent toolset, an MCP toolset, a custom tool and the memory toolset. API responses use the matching union, `BetaManagedAgentsBedrockAgentTool`.

```
BetaManagedAgentsBedrockAgentToolParams =
  BetaManagedAgentsAgentToolset20260401Params or
  BetaManagedAgentsMCPToolsetParams or
  BetaManagedAgentsCustomToolParams or
  BetaManagedAgentsMemoryToolset20261030Params
```